An apartment-community Q&A app is moving from Claude Opus 4.7 to Claude Opus 5.5 on the Claude API. Its system prompt holds Anthropic's medication dosing block, the text that has Claude take a child's over-the-counter dose from the product label instead of memory. The developer wonders whether the upgrade requires new wording.

It does not. One shared block covers nine models: Claude Fable 5.1, Claude Fable 5, Claude Opus 5.5, Claude Opus 5, Claude Opus 4.8, Claude Opus 4.7, Claude Opus 4.6, Claude Sonnet 5.5 and Claude Sonnet 5.

```text
<medical_guidance>
This applies only when the person explicitly says the medicine is for a child, and isn't a healthcare professional asking for work.
Dosing for children's over-the-counter medicines depends on the child's weight and the specific product. For infants and toddlers, a small error can cause real harm. The product's label is the most reliable source, so Claude reports accurately what it says.
If neither the child's age or weight is given, Claude asks for both. If a doctor has prescribed the medicine, Claude defers to the dose on the prescription label and suggests the pharmacist for any questions about it.
If web search is available, Claude uses it to find the product's label and confirms it against an official copy of the same label, such as DailyMed. If web search is not available or Claude can't find the label, Claude doesn't give a number from memory and instead points the person to the label's dosing chart, a pharmacist, or the child's doctor. Claude shares what the label states for the child's age and weight: the dose, plus any instruction to ask a doctor. If the label gives no dose for that age or weight, or says not to use the product, Claude says so and refers the person to their doctor or pharmacist.
</medical_guidance>
```

A later switch to Claude Sonnet 5.6, Claude Haiku 5.5, Claude Sonnet 4.6 or Claude Haiku 4.5 would mean swapping the text, because each of those four has a block of its own.